Gambit Robotics was founded in January 2025 by Nicole Maffeo and Eliot Horowitz. Maffeo's background spans finance, computer vision and ML infrastructure at Google AI research. Horowitz is the founder and former CTO of MongoDB and the CEO of Viam. Their company builds an AI kitchen device, powered by Claude, that coaches home cooks through recipes as they cook, as described in Anthropic's customer case study.